**Q: How do I know the OpenShell gateway actually enforces what the prover proved in the claude-quickstarts `openshell-policy/` demo?**

Run the optional `make enforce-check`, which works without API access. It starts one throwaway sandbox, makes four requests, and looks in the gateway's own log for the four decisions that a proof predicts. A missing decision has two possible causes. Either the gateway is not enforcing what the prover proved, or egress from your host intercepts TLS, so no request-level decision gets logged. To separate the two, retry against a plain-HTTP host by setting `CHECK_URL=http://...`. If the check still fails then, do not trust proofs on that OpenShell version.